**Q: There's a leftover `speed: "fast"` in our Claude Opus 4.6 code. It seems harmless, since we get standard speed anyway. Fine to leave it when we move to Claude Opus 5.6?**

Take it out if standard speed is what you want. Claude Opus 4.6 can accept `speed: "fast"` and still run the request at standard speed, which is how the setting survives unnoticed in code like yours.

Claude Opus 5.6 treats it differently. Where that model has fast mode, such as Claude Models on Google Cloud (Anthropic managed or Google managed), the same requests are billed at premium prices. Where fast mode isn't available for the request, the parameter causes an error. Removing `speed` keeps you at standard speed. On the Messages API, also remove the `fast-mode-2026-02-01` beta header if you send it.